**`prompt`, `tags`, `attachments`, `meta`: row fields the report uses for display**

`prompt`, `tags`, `attachments` and `meta` shape how an eval case appears in the `/claude-api hillclimb` report for a Claude-powered app. All four are fields of a `results.jsonl` row.

- `prompt` holds the full prompt text.
- `tags` is ordered, and `tags[0]` serves as the primary grouping key.
- `attachments` is optional and lists `{kind: "image"|"file"|"url", ref, alt?}` items shown alongside the prompt.
- `meta` is optional, accepts any dict, and appears in the transcript header.